An operator configures a proxy to drop the `User-Agent` header from the model calls of a self-hosted Claude Managed Agents server. Anthropic can still count those calls as self-hosted usage if they reach Anthropic with a certain field in the request body. That same field can continue onward when a gateway or proxy forwards a call to another provider. The field is `metadata.user_id`, and the label that it carries is `cma-server`.